`sshHostAllowlist` should list only hosts that you trust when Claude Desktop runs SSH Code sessions with Claude Models on Google Cloud (Anthropic managed). Unless a launcher starts the session, the host receives the helper script's token or the token of in-app Google sign-in with the default scopes, and the SSH user or a root user can get it. Commands, hooks and local MCP servers on the host may be able to use a credentials file stored there. A service account key is a long-lived secret, so place it only on trusted hosts, readable only by the SSH user.